While reviewing failure modes for a screenplay-feedback product, an architect spots a possible loop: the alert about a broken encryption key might itself depend on that key.

The concern is valid for organization webhooks (beta, Claude API). The customer-managed key on the organization's default workspace may encrypt a webhook endpoint's name, description, or signing secret. If it does and that key fails, the endpoint might miss every event until the key works again. The gap covers all event types, including the `external_key.failed` event for that very key.

Silence from the endpoint is therefore no proof of health. The architect adds alerts on the Messages API errors `cmek_key_disabled`, `cmek_key_network_blocked` and `cmek_key_unreachable`, and schedules a regular catch-up on missed events. The workspace check uses `include_default=true` when listing workspaces and matches the key's ID in `external_key_id`.